The Open Targets connector is an integration for Claude that opens up the Open Targets Platform, a resource for identifying and prioritizing therapeutic drug targets on the basis of their associations with diseases. Once it is connected, a Claude user can explore the supporting data, prioritize drug targets and assess disease associations more quickly.